**`mcpScheduledTaskApprovalLifetimeDays` and `keepAwakeEnabled` (Claude Desktop)**

`mcpScheduledTaskApprovalLifetimeDays` is an integer that sets the scheduled-task tool approval lifetime, and `keepAwakeEnabled` is a boolean that allows keep awake. Both are Claude Desktop MDM keys, meant for plist or registry deployment, and both first shipped in v2.7032.0 (2026-09-22). For local-file or bootstrap remote configuration, the first is written under `mcp` and the second under `workspace`:

```json
{
  "mcp": {
    "scheduledTaskApprovalLifetimeDays": "<integer>"
  },
  "workspace": {
    "keepAwakeEnabled": "<boolean>"
  }
}
```